A bookkeeper receives an Excel workbook from a client and opens it in Google Sheets. Claude, which she used there yesterday, is missing from the Extensions menu.

The cause is the file type. Claude for Google Workspace, the beta Claude sidebar, works only in Google Docs, Google Sheets, and Google Slides files. Google doesn't support extensions in Word, Excel, or PowerPoint files, even when they are opened inside Docs, Sheets, or Slides. The fix is to convert the file first. She chooses File > Save as Google Sheets, then opens Claude in the new file through Extensions > Claude > "Open Claude". A Word file needs File > Save as Google Docs, and a PowerPoint file needs File > Save as Google Slides.